To be alerted whenever the set of trusted certificate authorities (CAs) on a Claude Enterprise MCP tunnel grows or shrinks, turn to the Compliance API, which must be turned on. A CA joining the tunnel and a CA being revoked each have their own activity, and both deserve an alert rule. For an addition, match `tunnel_certificate_added`. For a revocation, match `tunnel_certificate_revoked`. Scheduled CA checks are still needed alongside these alerts.